A backend developer moving list-indexing code from Python to TypeScript finds the word "undefined" glued into his output, though the compiler raised no complaint.

The same trap appears in the run1-toml difference report from Anthropic's code-migration-kit-with-claude-code repository. In Python toml 0.10.2, `_dump_str('\x01')`, a leading control character, raises IndexError. Translation A, built from the rulebook, silently returned `"01xundefined"`, because JavaScript's out-of-bounds `parts[1]` yields `undefined` and it was concatenated unmarked. Translation B, the scratch baseline, returned valid output.

The report ruled "both wrong". A should have thrown where Python throws, and B intentionally diverged from the parity baseline, meaning the original's behavior. The rulebook had no rule for Python's IndexError-raising index access versus JavaScript's silent `undefined`, and that gap let A's defect pass tsc unflagged. It became Amendment 2.